While browsing the partner-built Zoom plugin for Claude in Anthropic's knowledge-work-plugins repository, a tools engineer named Tomas found `RUNBOOK.md` in `skills/video-sdk/macos/`. He wondered whether the skill starts from that file and whether a skill has to include one.

The file answers both questions itself. The Video SDK macOS 5-Minute Preflight Runbook says that the skill's entrypoint is `SKILL.md`. About its own status it says: "This runbook is an operational convention (recommended), not a required skill file."

So Tomas should read `SKILL.md` when he wants to see where the skill begins. He can treat `RUNBOOK.md` as a recommended companion, a set of checks to run before deep debugging of a Zoom Video SDK integration on macOS.